**Billing events in the Compliance API?**

*Looking for payment method changes, the switch to prepaid, and views of the cost report.*

The activity feed at `GET /v1/compliance/activities` includes a type for each of those. `payment_method_updated` means the organization's default payment method was updated, while `payment_method_removed` means a saved payment method was removed from the organization. An upgrade of the organization's API billing to the prepaid plan is `platform_billing_upgraded_to_prepaid`, and a view of the cost report is `platform_cost_report_viewed`.

The two payment method types have no `platform_` prefix, so copy the names exactly into `activity_types[]`:

```
GET /v1/compliance/activities?activity_types[]=payment_method_updated&activity_types[]=payment_method_removed
```